While reviewing a helper for the official Anthropic SDK for C#, Sofia notices two things. A branch throws when it meets a value outside the ones it lists, and an array of field names has been typed out by hand even though generated code holds the same names.

REVIEW.md in anthropics/anthropic-sdk-csharp has a rule for each, and both are reported as Important. One covers code that fails on an enum member, union variant or field that the current version does not know. The throwing branch fits.

The other covers a hand-written list of fields, variants or names that generated code also carries. It has two further conditions: a missed member would cause a bug, and there is no tripwire test, meaning a test that catches the missed member. Sofia checks both conditions before reporting the array.